A school's homework-hint service is already built and shipped as a jar. At one new campus, outbound traffic has to pass through a gateway machine, and the developer fears a rebuild for that site alone.

With the Anthropic Java SDK, the launch command can be enough. The client follows the JVM's proxy settings by default, such as `-Dhttps.proxyHost`, so the campus can start the same jar with its own proxy setting and the calls to the Claude API use it.

Should the developer later prefer to choose the proxy inside the program, the client builder has a `proxy()` method that takes a `java.net.Proxy` object:

```java
AnthropicClient client = AnthropicOkHttpClient.builder()
    .fromEnv()
    .proxy(new Proxy(Proxy.Type.HTTP, new InetSocketAddress("proxy.example.com", 8080)))
    .build();
```